**Q: Am I right that `skills.sandbox_path` on `anthropic_beta_bedrock_agent` carries nothing but a path?**

Yes. `skills.sandbox_path` has a single read-only field, `path`, a String holding the absolute path of the skills folder. Its full schema path is `skills.sandbox_path.path`. This is in the Anthropic Terraform provider's `anthropic_beta_bedrock_agent` data source, which reads a Managed Agents agent on Amazon Bedrock and lists the folders of skills available to that agent under `skills`. The other nested attribute in that list, `s3_mount`, is the larger one, with `mount_path`, `region` and `s3_uri`. Take care not to mix up the names: `sandbox_path` uses `path`, while `mount_path` belongs to `s3_mount`.